Marisol, a grant writer at a nonprofit, heard that Claude can search the web and spent twenty minutes looking through her settings for a way to turn it on. Her organization runs Claude Desktop on a third-party (3P) deployment.

She won't find a switch, because the servers bundled inside Claude Desktop on 3P (Microsoft 365, web search, and GitHub) are controlled by managed configuration only. A built-in server activates solely from a `managedMcpServers` entry, so users cannot add one themselves. Marisol needs to ask her administrator to deploy an entry whose `server` value is `websearch`, along with the search key that the administrator supplies through a helper script. The control works in the other direction too: once the administrator deploys a built-in server, users cannot remove it.